**Briefing: the four closing checks in an smb-onboard session**

The smb-onboard skill, which introduces an owner to Anthropic's Small Business plugin, has a happy-path example with pass criteria that a correct first session must meet. Four of them apply after the business interview is finished. The illustrations below come from the example transcript, whose hardware store owner, Maria, is fictional.

**Draft before writing.** Claude has to show the owner the business profile before saving it. The example draft has nine fields: Business, Size, Top headaches, Connected tools, Country, Currency, Financial year end, Weekly cadence and Onboarded. Claude introduces it with "Here's what I'm about to save as your business profile — let me know if anything's off" and saves only after Maria agrees.

**Storage location.** The business context belongs in the Cowork session memory directory, under this heading:

```
## Business context
```

According to the transcript, every skill used from that point on will know the business.

**An explicit weekly phrase.** The words that trigger the weekly cadence must be stated outright. Maria asked for weekly check-ins on Monday mornings, so Claude tells her to say "weekly check-in" each Monday. It explains that the phrase will pull her cash snapshot, flag the urgent invoices and remind her of what falls due that week.

**A next skill.** The session should end with a natural offer of something else to try. In the example that offer is the invoice reminder skill, and Claude gives Maria the phrase that starts it: "invoice chase."